# Worked example: what Claude receives from an array-form `systemPrompt`

The TypeScript Claude Agent SDK accepts a custom system prompt as an array of strings, a form that the Python SDK lacks. The constant `SYSTEM_PROMPT_DYNAMIC_BOUNDARY` marks where static text ends and per-request text begins. Three arrays show how the SDK assembles the prompt.

```typescript
import { query, SYSTEM_PROMPT_DYNAMIC_BOUNDARY } from "@anthropic-ai/claude-agent-sdk";

const role = "You triage support tickets.";
const rules = "Label each ticket by severity.";
const customer = "Customer plan: Enterprise.";
const history = "Other open tickets from this customer: 3.";

const a = [role, rules, SYSTEM_PROMPT_DYNAMIC_BOUNDARY, customer, history];
const b = [role, SYSTEM_PROMPT_DYNAMIC_BOUNDARY, rules, SYSTEM_PROMPT_DYNAMIC_BOUNDARY, customer];
const c = [role, rules, customer];
```

Each would be passed to `query` as, for instance, `options: { systemPrompt: a }`.

**Array `a`** yields two text blocks, each with a cache breakpoint of its own. The first holds `role` and `rules` with a blank line between them, and the second holds `customer` and `history`, joined the same way. The SDK strips the marker, so Claude never sees its text.

**Array `b`** has the marker twice, and only the first one splits. Block one is `role` alone. The second marker is removed, which places `rules` in the same block as `customer`.

**Array `c`** has no marker. All three strings become a single block, the same as passing one string.

Splitting has a version floor in two situations. It takes Claude Code v2.1.334 or later on platforms other than the Claude API and Claude Platform on AWS (such as Amazon Bedrock or an LLM gateway), and wherever pre-release capabilities are off, such as with `CLAUDE_CODE_DISABLE_EXPERIMENTAL_BETAS=1`. The TypeScript SDK bundles such a version from v0.3.334.